**Q: Checking my understanding of Clinical Trial Forecast: a trial that shows up in web search with only thin details shouldn't be flagged as not found. Correct?**

Correct. When Anthropic's Clinical Trial Forecast skill builds a trial record from web search, which happens only in a run with no registry connector and no web fetch, it tells Claude to write the following only if no search result shows that the trial exists:

```json
"found": false
```

Sparse results do not meet that condition. If a result shows the trial exists but states few details, Claude fills the fields that results do state and leaves the rest null or [].